**Q: `trajectory/scores.tsv` is just numbers per case per round. Can the analyzer subagent in my Claude eval loop get the entire file?**

No, filter it to train rows first. The file shows how each case has moved across every prior hill-climbing round, and the movement of test rows is held-out signal. Feeding it into a change proposal leaks the test set even though no test transcript was opened. Keep only the rows whose case ID is in `_state.json.train_ids` before anyone picks focus cases, and pass only those rows to the analyzer. The analyzer's prompt closes the same gap with an explicit line:

> Do not reference test cases.